**Q: We rolled a plugin back through the API last week. Today I uploaded the fix, and members still get the old build. Bug?**

That is expected in the Claude Enterprise Plugins API. Rolling back by setting `served_version_id` pinned the plugin, which means later uploads are no longer served automatically. On a pinned plugin, an upload stores the new version and nothing more. Members receive it only after someone chooses it as the served version.

To promote your fix with the Python SDK, pass its version ID (scope `write:plugins`):

```python
client = anthropic.Anthropic()

plugin = client.organization.plugins.update(
    "plugin_01Hq3vX8kZcN2mB7pR4tY9wL",
    served_version_id="pluginver_01Jd5sK2nQ8wE4rT6yU1iO3p",
)
```

When content scanning is on, the version must be one members can be served. The plugin stays pinned, as a pin cannot be removed through the API or in claude.ai.